**Claude Managed Agents for Amazon Bedrock: memory store beta**

Claude Managed Agents for Amazon Bedrock uses a different beta name for memory store endpoints than the Claude API does. On this Bedrock offering, those endpoints take `managed-agents-2026-04-01`. The Claude API's own memory store endpoints, `/v1/memory_stores` and its sub-resources, require `agent-memory-2026-07-22`. The correct beta name for a memory store request therefore depends on the platform receiving it.